Updating all clients is the cost of adding a protocol-defined custom error code, since each one has to learn the new value. JSON-RPC libraries universally understand `-32602` (Invalid Params), and its meaning already fits a request for a resource that is missing. This comparison is part of the rationale in SEP-2164, dated 2026-01-28, the Model Context Protocol (MCP) proposal that turned down a custom resource-not-found code and standardized on `-32602`.